A developer for a bank of library study-room computers is writing the code that runs when a patron closes the video app. She knows several things must be shut down and wonders what order to use.

The production review in the Video SDK Windows guide of the partner-built Zoom plugin, in Anthropic's knowledge-work-plugins repository, checked this in the native C++ Win32 sample, ZoomVideoSDK.Win32. It approved the sample's cleanup sequence, which has four steps:

1. leave
2. removeListener
3. cleanup
4. destroy

The review recorded the order as "leave → removeListener → cleanup → destroy" among the things the sample did well. Although the order passed, the review separately noted a low-severity issue: main.cpp had no WM_DESTROY handler, and it recommended adding cleanup in WM_DESTROY. She can follow the approved order and run it from that handler.